**Service role, assumed role or token: how do I decide for Claude on Bedrock?**

*I've been handed the auth decision for a new project on Claude in Amazon Bedrock and want a simple rule.*

Let your security requirements decide among the three supported paths for the `bedrock-mantle` endpoint.

1. Pick a **Bedrock service role** with AWS-managed keys for the most secure, long-lived access. This is the recommended path.
2. Pick **IAM assumed roles** when access should be federated through an identity provider. Sessions run for 12 hours at most.
3. Pick a **bearer token**, which AWS calls an Amazon Bedrock API key, when your software can't sign requests. It is the least preferred of the three, because AWS recommends signing with temporary AWS credentials whenever possible.